**We keep a tailored system prompt and tool list per Claude model. Can we swap them in at the moment we switch models mid-conversation?**

Keep the system prompt, tools and earlier messages the same across the switch. On a model with preserved thinking, such as Claude Opus 5.6 or Claude Fable 5.2, each thinking block is tied to the `system`, `tools` and messages that came before it. The prefix check catches changes to that content, and a request that fails it can get a 400 error from the Claude API.

One exception exists: a switch to a model that doesn't accept system messages. Any switch can pick such a model, including one made for you by a router or a fallback.